**Decision guide: which sub-agent a siege launch uses**

In the `/math-proof:siege` skill of the math-proof plugin, the orchestrating Claude session starts every judge step and every worker as a new subagent through the Agent tool. It always sets `subagent_type` explicitly, and it never reuses, resumes or messages an earlier subagent. Each launch therefore needs a type, which the questions below settle. ESC_ROUND is the round from which, if no complete proof or disproof is in hand, a round may send more questions to higher-effort workers.

**Is this a judge step?** Use `math-proof-judge`.

**Is this a round wave, or a re-run within one?** Go by the round number. Rounds before ESC_ROUND use `math-proof-worker`. Round ESC_ROUND and every round after it use `math-proof-worker-deep`.

**Is this a worker of the proof tail?** The tail is the phase after the rounds end, and its workers are the extra-query waves, the commit wave and r3_verify. They use `math-proof-worker-deep` if a wave ran in round ESC_ROUND or later, which state.md shows as R ≥ ESC_ROUND. Otherwise they use `math-proof-worker`.

**Does the attempt look stuck, or nearly done?** That impression plays no part. The skill makes the choice purely by round number, never by the orchestrator's own view of progress.

**Which form of the name goes in `subagent_type`?** This is decided separately for each of the three seats. If the agent list offers the bare name, such as `math-proof-worker`, that name is used; if not, the plugin-scoped form, such as `math-proof:math-proof-worker`. A bare-named copy in a user's or project's agents directory is how that one seat is customized. The two forms may be mixed, and state.md records each choice.